**Q: How often do the MCP people actually meet to vote on things? I have a fairly small proposal and I'm wondering whether it has to wait for some big in-person gathering.**

It doesn't depend on one. The Core Maintainer group of the Model Context Protocol project, which steers the specification and overall direction, meets every two weeks to discuss and vote on proposals and to cover any other topics that need attention. For smaller proposals, the maintainers' shared Discord server can be used for both discussion and voting if needed.

In-person gatherings run on a slower schedule. The Lead Maintainer, Core Maintainer and Maintainer group should attempt to meet face to face every three to six months, which is a goal to aim for, not a guaranteed date.